**`ComputerKeyInput` fields**

`ComputerKeyInput` is the input object for the `key` action of the `computer` toolset in the Claude Messages API. Its `text` string gives the key or key combination to press. Its `repeat` field is an optional number, which may also be null, stating how many times to repeat the key press. `repeat` defaults to 1, with a minimum of 1 and a maximum of 100.

```json
{ "text": "Down", "repeat": 10 }
```